Before committing to a roadmap, a parcel-routing startup wants to learn the best that Claude Fable 5.2 can possibly do on twenty of its nastiest planning puzzles. It is a one-time experiment, and nobody minds if it takes all weekend.

This is a job for `max`, the top effort level. Measuring the model's ceiling is one of its two purposes; the other is the rare task where time and tokens don't matter. Its most reasonable use is open-ended problems such as scientific discovery and mathematics. The cost is real: on Claude Fable 5.2, turns at `max` are slow and use many more tokens than at `xhigh`. The startup should set `effort` to `max` for the twenty puzzles and compare the results with `high`. The everyday dispatch product should start from `high`, since gains above that level are uneven and task-dependent.